**What search, recommendations and anomaly detection share**

Search, recommendations and anomaly detection can all be built on a measure of how far apart strings are. Once that distance is available, strings can be compared for similarity or grouped into clusters. According to the Claude Cookbooks embeddings guide from Anthropic, these three uses (search being popular in RAG architectures) are examples from a wider range, and the technique that supplies the distance is text embeddings, numerical vectors that stand for text strings.